Each time a shopper taps "ask about this sofa," a furniture retailer's app sends Claude the full returns policy, style guide and catalog notes without caching any of it. The spinner before the first word bothers the design team, who assumed the bulky prompt was a one-time cost.

It is a recurring one. On the Claude API, every uncached input token adds to time to first token (TTFT), the delay before the reply starts, and it does so on every call that sends it. A block of text resent uncached in fifty calls lengthens the wait in all fifty.

Since the wait that matters here is the first token, giving the model less to read is a real latency lever. Prompt caching also addresses it: a cache read skips reprocessing the prefix, so TTFT drops on calls that read it. The seconds gained have to be measured on the app.